Years of batch files have left Walter, a systems administrator, wary of old-style Windows deletes. Before rolling out Claude Code with the PowerShell tool enabled, he asks whether Claude could sidestep a blocked `Remove-Item` by handing the job to `cmd`:

```powershell
cmd /c rd /s /q C:\Users
```

By default Claude Code denies that command too, in every permission mode and without asking the user. The system-path check covers `rd`, `rmdir`, `del`, and `erase` when Claude runs them through `cmd`. System paths are the filesystem root and drive roots, their top-level directories, and the user's home directory.

Walter should confirm versions across his machines, because the `cmd` check requires Claude Code v2.1.283 or later. He should also know that setting `CLAUDE_CODE_DISABLE_POWERSHELL_CMD_RM_DENY=1` in the environment that launches Claude Code turns this check off.